`system` and `skills` are the two fields of `agent_with_overrides` that clear unconditionally for a Claude Managed Agents (beta) session. Clearing means setting the field to `null` (`None` in Python) or, for a list field, to an empty array. The remaining fields carry exceptions: `model` can never be cleared, while `tools` and `mcp_servers` return a 400 error under certain conditions.

```python
session = client.beta.sessions.create(
    agent={
        "type": "agent_with_overrides",
        "id": agent.id,
        "system": None,
        "skills": [],
    },
    environment_id=environment.id,
)
```